The Fastly Agent Toolkit's listing in the Claude plugin marketplace suggests example prompts to try with a coding agent once the plugin's skills are installed. They include "Lint my VCL files and fix any errors", "Set up a local Viceroy dev server for this Compute app", "Configure a new Fastly service with caching and WAF rules", "Transpile my XVCL files to VCL and test them with Falco", and "Help me set up logging endpoints and purge strategies for this Fastly service".